Mode 1 of the internal-investigation skill, in the employment-legal plugin of Anthropic's claude-for-legal repository, opens a new matter. It is triggered by the phrases "open an investigation" or "start an investigation into", or by this command:

```
/employment-legal:investigation-open
```

Its intake step asks in a single block for the allegation in plain terms, the complainant or trigger (complaint, tip, audit, manager observation), the respondent or subject, the approximate timeframe, whether the matter is attorney-directed, the investigation type, and representation and employer status.